A retired thinking setting, contradictory rules, and a hand-rolled scratchpad are three examples of stale text that no longer fits the Claude model in use. This kind of leftover costs accuracy rather than money. In Anthropic's support-desk evaluation, removing each one restored accuracy on Claude Opus 5. The scratchpad was a problem because it conflicted with the model's own thinking.